Two conditions decide which organization can download the file with the API: approval to offer Enterprise Frontier Safeguards (EFS), and acceptance of the EFS terms. The organization must be a Claude Platform one, even when you offer EFS on Claude Models on Google Cloud (Anthropic managed) or Claude Platform on AWS. As an alternative, your Anthropic account team can send it to you. Either route gets you the EFS eligibility list.